**Q: Our support flow has the customer give a code to the agent. Where does that code come from in the Zoom plugin's co-browsing form example?**

It arrives through a session event from the Zoom Cobrowse SDK. In the Form Completion Assistant quick start of the partner-built Zoom plugin (Anthropic's knowledge-work-plugins repository), the page listens for `pincode_updated` on the session object. The handler reads `payload.pincode`, writes it into the help widget and makes the widget visible under the text "Share this PIN with your support agent:".

```javascript
session.on("pincode_updated", (payload) => {
  document.getElementById("pin-code").innerText = payload.pincode;
  document.getElementById("help-widget").style.display = "block";

  // Optional: Auto-dial support or show phone number
  showSupportContact(payload.pincode);
});
```

The final call, to the app's own `showSupportContact`, is marked optional.